Custom domains, domain availability, DNS records and DNS provider zones each appear in the name of a tool in one Claude marketplace plugin. In that order, the tools are `addSpaceCustomDomain`, `checkDomainAvailabilityBatch`, `applyDomainDnsRecordBatch` and `attachDomainDnsProviderZone`. All four belong to Spacefast, a plugin for publishing shareable work, whose listing says that users can connect their own domain.